Enterprise Frontier Safeguards (EFS) is offered in beta under the customer's agreement with Anthropic, such as the Internal use only terms, the Commercial Terms of Service, and the Service Specific Terms. Setting it up on Claude Platform on AWS takes the Claude Console Admin role, EFS access for the organization, and IAM permissions for the IAM principal. The work is done in the Claude Console in three parts: adding storage buckets and encryption keys, turning on EFS for a workspace, and checking the setup.